The `{webhook_endpoint_id}` path segment in Claude API organization webhooks (beta) has to match an endpoint in your own organization, or the request returns a `404`. Four Admin API requests use it:

```
GET    /v1/organizations/webhooks/{webhook_endpoint_id}
POST   /v1/organizations/webhooks/{webhook_endpoint_id}
DELETE /v1/organizations/webhooks/{webhook_endpoint_id}
POST   /v1/organizations/webhooks/{webhook_endpoint_id}/regenerate_signing_secret
```

They get, update, and delete an endpoint, and replace its signing secret. An unmatched ID is one of several causes of a `404`; a missing beta header is another.